**Which switch controls the research bot?**

A coffee importer's internal bot looks up market news on the web, opens supplier pages, and reaches a stock system through the MCP connector. The admin, Yusuf, plans to stop colleagues' apps from passing pictures and PDFs as links, and the bot's developer worries that its other online abilities are tied to the same switch.

They are governed separately. On the **Capabilities** page of the Claude Console, web search, web fetch, and the MCP connector each have settings apart from **Allow images and PDFs by URL**, which concerns images and PDFs that have a `url` source. Yusuf can turn off the link setting alone, and restricting the other features means using their own settings.

The link setting is on by default, may need up to an hour to apply, and is available only on the Claude API, Claude Platform on AWS, and Claude Models on Google Cloud (Anthropic managed).